**Why does one Claude Code scheduled run show up when the others don't?**

*I've used the Compliance API for a while and expected all or nothing. We have several cloud scheduled tasks, and only one ever appears in my session pulls.*

Check whether that run belongs to a project in the new projects experience. Every run of a Claude Code cloud scheduled task is a Claude Code cloud session, and neither the local nor the remote session endpoints return those sessions, which explains the missing runs. The exception is a cloud session that belongs to a project in the new projects experience; the session endpoints can return such a run, and `project_ids[]` is the relevant filter. Coverage of the new projects experience is in beta.